**`ant auth login --scope org:admin`**

This command is one of two ways to obtain an OAuth access token with the `org:admin` scope:

```bash
ant auth login --scope org:admin
```

The other way is a workload identity federation rule. A token from either route satisfies the Claude API's Get Federation Issuer endpoint, `GET /v1/organizations/federation_issuers/{federation_issuer_id}`, which retrieves a registered external OIDC identity provider by ID. That endpoint does not accept Admin API keys.